**Q: I'm new to the Environments part of the Claude API and keep seeing "work items" mentioned. What can I actually do with them through the API?**

The beta Environments section of the Claude API reference has a group called Work, which manages the work items in an environment. All of its endpoints sit under `/v1/environments/{environment_id}/work`, and there are eight operations:

- Get Work Item
- Poll for Work
- Acknowledge Work
- Record Heartbeat
- Stop Work
- List Work Items
- Update Work Item
- Get Queue Statistics

Together they let you read one item or list them, change an item's metadata, stop an item and check statistics about the queue. Polling, acknowledging and heartbeats are handled automatically by the pre-built environment worker in the SDKs and CLI.